**Reading `"50000"` and `"41280.125"` correctly**

For an organization billed in USD, `"50000"` means 500.00 dollars, because amounts arrive as strings counted in cents. Showing dollars takes a decimal parse and a division by 100; binary floating-point should be avoided when values are large. A figure such as `"41280.125"` shows that fractions of a minor unit can occur in a member's accrued usage credit for the current period, reported as `period_to_date_spend`. This minor-unit string format, in the organization's billing currency, covers all monetary values in the Claude Enterprise Admin API, a public beta for Enterprise plans with usage credits enabled.